# Questions and answers: a bundled usage and rate-limit reporting tool on the Anthropic TypeScript SDK

**Which release added Claude Tag to usage reports?**
Version 0.124.0 of the Anthropic TypeScript SDK, dated 2026-09-04, added a Claude Tag category and user breakdowns to usage reports.

**The tool works across several workspaces. When did sending a workspace ID become more widely supported?**
That was also 0.124.0, which added support for sending a workspace ID on more endpoints than before.

**The rate-limit table reads `group_type`. Should that change?**
Yes. Version 0.127.0 (2026-09-18) deprecated `group_type` on rate limits. The same release added `group`, which includes a `display_name`.

**Where did `include_inherited` and `source` come from?**
Both were added to workspace rate limits in version 0.129.0, released on 2026-09-28. They were not part of the 0.127.0 change, so a tool that uses them needs the later release.

**The tool calls only a few endpoints. Can a bundler leave out the rest of the SDK?**
Two performance improvements in version 0.126.0 (2026-09-15) were made for that purpose. The first added this setting, which lets bundlers drop modules that are unused:

```json
"sideEffects": false
```

The second marked the SDK's classes as pure, which lets bundlers drop unused classes.

**What single version covers all of the above?**
The releases involved are 0.124.0, 0.126.0, 0.127.0 and 0.129.0. The newest of them, 0.129.0, is the minimum for the complete set.